With single sign-on to an LLM gateway deployed, Claude Desktop renews each user's token in the background so that people stay signed in. A browser sign-in is needed at two moments. A session that the tenant's policy lets expire, or one that gets revoked, brings up the **Sign in again** prompt. The first sign-in comes the next time the user opens the app after deployment, through the button labeled **Sign in with your organization**.